**Hybrid retrieval with a multi-index pipeline**

Retrieval-augmented generation (RAG) depends on finding the text chunks that answer a question. The Claude Academy course Building with the Claude API develops two ways of finding them in Python. Semantic search uses vector embeddings and lives in a class named `VectorIndex`. Lexical search uses the BM25 method and lives in a class named `BM25Index`. The course's multi-index pipeline joins the two into one hybrid search so that the application benefits from what each approach does well.

Joining them is straightforward because the two classes expose nearly identical APIs. Each has an `add_document()` method and a `search()` method. A third class, `Retriever`, wraps both indexes and relies on those shared methods, which avoids tight coupling to either implementation.

`Retriever` works as a coordinator. A user's question reaches it first, and it then does three things:

1. It forwards the query to every index it wraps.
2. It gathers the ranked results that come back.
3. It merges those results into a single list using a technique called reciprocal rank fusion.

The merge needs a real technique because appending one result list to the other does not work. Vector search and BM25 score documents under different systems, so their outputs have to be normalized before they can be combined fairly. Reciprocal rank fusion does this by working from each chunk's position in each ranking.

The design is modular. `VectorIndex` handles semantic search, `BM25Index` handles lexical search, and each stays focused and testable. Their strengths come together in one place, the `Retriever`.